How large can a screenshot be when an agent needs to see the screen it is working on? The upper bound is 2576px / 3.75MP, and resolutions below that limit work as well, so no single size is mandatory. This figure is the maximum resolution for computer use with Claude Opus 4.8 on Claude Platform, the capability that lets the model operate a computer from screen images.